**`scheduled_review.py`**

`scheduled_review.py` is the companion script that puts the Claude Cookbook scheduled repository reviewer on cron. Written for the Python Claude Agent SDK, it prints a `VERDICT` line and completion lines that can be found with grep. Its failure handling is deliberately narrow: an `except ResultError` path catches the SDK's typed error and exits with a non-zero status. `ResultError` arrived in `claude-agent-sdk` 0.2.140, so the script needs that release or a later one.